`@claude stop` stops PR Steward, the Claude agent that works on GitHub pull requests, on a single pull request. The command must be the whole comment:

```text
@claude stop
```

Removing the `claude-pr-steward-watching` label does the same job. Both affect one pull request. To turn PR Steward off or limit it on every pull request that you open, change your PR Steward settings in **Settings > Code** on claude.ai.